**Allowing, stopping or escalating a tool call in Claude Code**

A hook that runs before a Claude Code tool call, on the PreToolUse event, has three ordinary outcomes to pick from. It can let the call proceed (`allow`), halt it (`deny`), or leave the choice to the user (`ask`). Only in non-interactive `-p` runs, where a calling process pauses the tool and later resumes it, does the seldom-needed `defer` apply. The hook reports its choice by writing JSON to standard out and exiting with code 0. The chosen value goes in the field named `permissionDecision`.